A Python script running locally can read its Claude API key from the environment, so the key never appears in the code:

```python
from dotenv import load_dotenv
import os

load_dotenv()
my_api_key = os.getenv("ANTHROPIC_API_KEY")
```

The value comes from a `.env` file in the project directory, which must be listed in the source control ignore file (`.gitignore` for git) and contains this line:

```
ANTHROPIC_API_KEY=your-api-key-here
```

The `load_dotenv` function is supplied by the `python-dotenv` package, installed with:

```
pip install python-dotenv
```